**A vanished header line or an error on a binary header value**

Two header problems can show up in a Claude API client after the move to `anthropic` 1.x for Python, though most projects have nothing to edit. If a value disappears, look for one name spelled with two casings: names now match case-insensitively and the later entry wins, so join both values with a comma under a single name. If an exception is raised on a `bytes` value, convert it with `.decode()`.

```python
# tag is a bytes object
extra_headers={"X-Tag": tag.decode()}
```